**When Claude Code shows a plan in a sidebar**

A terminal width of 110 columns or more, a session that started in fullscreen mode, and Claude Code v2.1.346 or later are the three conditions for seeing Claude's plan in a sidebar. If the terminal is narrower than 110 columns, or the session didn't start in fullscreen mode, no sidebar appears. The command that opens the plan in the sidebar when all three conditions hold is `/plan`.